**One set of fixes for the terminal and the pipeline**

Support engineer Kwame is compiling remedies for failed resumes of Claude Code sessions that run in git worktrees (separate checkouts with their own branches). He started two lists, one for colleagues' terminals and one for `claude -p` and Agent SDK jobs.

A single list is enough. The refusal ending embedded in each non-interactive worktree-resume error is shared with the interactive resume notices, and it leads to the same recovery as it would after `Refusing to use <path> as an isolation worktree`. Some endings occur only in resume messages. Examples:

* `launch from the parent checkout`: launch from the main checkout; no recreation is needed.
* `it contains the protected checkout`: don't delete the directory; change the worktree path.
* `has git metadata that could not be resolved`: repair the main checkout, keep the worktree, and ignore the trailing advice to recreate it.

Kwame indexes his list by ending and disregards the opening words.